Priya runs infrastructure at a logistics company and is about to move her team's coding agents onto their own cluster. She wants to know which outbound destinations the containers should be able to reach.

Claude Code self-hosted environments, in public beta on Team and Enterprise plans, run cloud sessions on runners inside your network. For them, the answer is default-deny egress: deploy runner and session containers in a network segment or namespace where outbound traffic is limited to a short list. That list holds the hosts in the network requirements table, such as `api.anthropic.com`, plus your git host and the specific internal services that sessions need to reach. Priya adds her GitHub Enterprise host and her package registry mirror.

One exception applies. If her runners sit behind a self-hosted Agent Proxy, the runner egress rule replaces that list of allowed hosts.